**Q: What does `connection_token_workspace_id` control? My guess is that it points at the customer's workspace.**

It points at one of yours. `connection_token_workspace_id` is a setting on a Linked billing OAuth app (beta on Claude Platform), and the Claude Console labels it **Default workspace for platform auth mode OAuth tokens**. It names the single workspace in your own Claude organization where requests made with a customer's access token run. That workspace is called the app's default workspace. Every new app has to have one, including an app whose back end bills only with its operator service account's credential and never sends a customer's token.